Elena's publishing pipeline starts each session with an editor agent, swaps in a fact-checking agent for one stage, and then clears the swap, expecting the editor to come back. The next turn runs with no agent at all.

The clearing call was made with `applyFlagSettings()`, the TypeScript Agent SDK's `Query` method for changing settings on a running session.

```typescript
await q.applyFlagSettings({ agent: null });
```

`agent: null` runs the main thread with no agent, starting with the next turn. It doesn't restore the `agent` option of `query()` or an `agent` from a settings file. If the cleared agent had applied its own model, the session returns to the model it resolved at startup.

To get the editor back, Elena has to set `agent` to it explicitly instead of passing `null`. The method is TypeScript-only and works only in streaming input mode.